Which headers belong on the request? Hana maintains an internal HTTP wrapper for her game studio's tooling, and she is adding a method that retires a workspace from the studio's Claude organization. She has to decide which header options the method exposes and whether they must be filled in.

Archive Workspace, the beta organization endpoint of the Claude API at `POST /v1/organizations/workspaces/{workspace_id}/archive`, lists two headers, and both are optional. The first, `anthropic-version`, is a string, for example `2026-10-21`. The second, `anthropic-beta`, is an array of `AnthropicBeta` values. Hana models one as an optional string and the other as an optional list. A curl call that sets only the version, alongside authentication, carries these lines:

```
-H 'anthropic-version: 2026-10-21'
-H "Authorization: Bearer $ANTHROPIC_API_KEY"
```